**How do I make reference memory truly untouchable for an agent on a self-hosted sandbox, local files included?**

Either disable `bash` or mount the memory path read-only. Marking the store `read_only` isn't enough for this goal in Claude Managed Agents self-hosted sandboxes, because that setting blocks upload to the Anthropic-hosted store and leaves the local working copy open to modification through `bash`.

The working copy is what the SDK's `EnvironmentWorker` downloads to `/mnt/memory/<store-name>/`. Without one of the two measures, a `bash` edit there is visible to later tool calls in the same session until the store next changes that memory. When the agent needs `bash` for other work, the read-only mount is the option that keeps it available.